Omar, an endpoint administrator, was asked when the device requirement changed for his company's Claude tools. He found one entry for Claude Code and assumed it covered Cowork as well.

It does not. The Compliance API records trusted device settings separately for each product. When he queries `GET /v1/compliance/activities` and opens a `ClaudeOrganizationSettingsUpdated` activity, the `updates` array uses `"claude_code_trusted_devices_required"` for the Claude Code trusted devices setting and `"cowork_trusted_devices_required"` for the Cowork trusted devices enforcement setting. Both updates carry an optional `previous_value` and an optional `current_value`, each a boolean or null. To answer the question for both products, Omar searches the feed for each `type` string on its own and reports the two histories side by side.